**Writing a plugin's installation setting after the 3.22.0 rename**

Beta callers who write a plugin's installation setting and still call `set` need the new name from Anthropic Java SDK 3.22.0 onward. That release of 2026-12-14 brought plugins and plugin marketplaces out of beta, and its beta plugins methods and commands dropped the `ce-plugins-2026-09-01` header because the API no longer requires it. The beta method and the matching CLI command took the name already used outside beta, which is `update`.